Speed and a clean context window are the two reasons StackBlitz's Dominic Elm gave for splitting up work inside Bolt's design system agent. Tasks can run in parallel, which helps overall speed, and the delegated work does not pollute the main agent's context window. The mechanism is the custom sub-agent, a separate agent that takes on a parallel task, which StackBlitz builds with the Claude Agent SDK.